Kenji is debugging a web service on his MacBook. The server was launched earlier from a separate terminal window, and he asks Claude Code to run `lsof` to inspect it. With the Bash sandbox on, the output holds less detail about that server than he expected.

Claude Code 2.1.323 explains the gap. That release changed the Bash sandbox on macOS so that `lsof` and similar tools may show less about processes a command did not start. Kenji's server is such a process, since it came from another window.

The changelog says these tools "may show less about processes a command did not start", so thin output from inside the sandbox can reflect this change and is weak evidence about the server itself. The entry is marked for macOS.